**What exactly has to be in a request for the 4.5-generation Opus or Haiku to reason between tool calls?**

Two things together. Claude Opus 4.5 (`claude-opus-4-5-20251101`) and Claude Haiku 4.5 (`claude-haiku-4-5-20251001`) have interleaved thinking, meaning thinking between tool calls, only as a beta on the Messages API. The request must use extended thinking, which is deprecated, and must also send this beta header:

```text
interleaved-thinking-2025-05-14
```

Either one alone is not enough. These two are the only models listed for that header. On models where the feature is available outside beta, such as Claude Opus 5.6 or Claude Haiku 5.5, interleaved thinking is part of adaptive thinking and is on by default in the Messages API.